The production configuration for a bakery chain's ordering agent began as a copy of the staging one. Its developer updated the tool server's address on the agent but missed the copy of that address on the stored credential. Both resources have matching Terraform names, yet the token isn't paired with the server.

Names play no part in the pairing. The API matches a vault credential to an agent's MCP server, the server that supplies the agent's tools, by URL alone. In the Anthropic Terraform provider (in beta), the `mcp_server_url` of the `anthropic_beta_vault_credential` must therefore be the same URL as the entry in the `mcp_servers` of the `anthropic_beta_agent`.

Defining the address once keeps the two equal:

```hcl
locals {
  orders_mcp_url = "https://orders.example.com/mcp"
}
```

The developer uses `local.orders_mcp_url` both for `mcp_server_url` and for the URL in the agent's `mcp_servers` entry.